# The `verify` skill of claude-for-msft-365-install

Anthropic's GitHub repository `anthropics/financial-services` contains the plugin claude-for-msft-365-install, admin tooling for configuring the Claude Office add-in to call an organization's own cloud (Vertex AI, Bedrock or an LLM gateway) instead of Anthropic's API. Its skill named `verify` describes how to check changes to the plugin's admin scripts and commands by driving them against an isolated fake `$HOME`.

The method follows from what the plugin is. It is admin CLI tooling rather than an app, so there is nothing to build and no server to boot. Its surface is the terminal: `scripts/*.sh` on macOS and `scripts/*.ps1` on Windows.

Static checks form the lint gate. `python3 scripts/check.py` runs from the repository root, not the plugin directory, and should be run before committing. It lints every manifest and installs its own pre-commit hook, which patch-bumps `.claude-plugin/plugin.json`. The gate also includes `bash -n claude-for-msft-365-install/scripts/<script>.sh`.

Behavioural testing on macOS relies on one property: every macOS script resolves Office paths from `$HOME`. Overriding that variable yields a throwaway sandbox, where the destructive `--apply` paths can run without touching real Office data.

The skill singles out one promise as the plugin's load-bearing claim: clearing a manifest never touches the user's chat history. The two kinds of data occupy different subtrees of each app's container, `~/Library/Containers/com.microsoft.<app>`. Manifests are in `Data/Documents/wef`, and storage is in `Data/Library/WebKit/WebsiteData`.

Windows is a separate obligation. Because macOS has no PowerShell, the skill tells Claude never to claim that the `.ps1` scripts work without running them on Windows. A change checked only on macOS counts as unverified until it has run on a real Windows host against Windows PowerShell 5.1, with a parse check ahead of the behavioural ones.